**Just scaffolding a Claude Code marketplace. No plugins yet, no description. Will validate throw errors?**

Neither gap counts as an Error. `claude plugin validate` reports both at the Warning level. With an empty `plugins` array in `marketplace.json`, you'll see `Marketplace has no plugins defined`. Without a `description`, you'll see `No marketplace description provided. Adding a description helps users understand what this marketplace offers`.

Other blank fields are treated more strictly, so fill those in first: an empty `name` gives the Error `Marketplace must have a name`, and an empty `owner.name` gives the Error `Author name cannot be empty`. The two Warnings clear once you add a plugin entry and a description.